**Q: Our console sits on an internal network, so I figured plain `http://` would be fine for `console.url` on a self-hosted Claude Managed Agents server. Is it?**

No. `console.url`, the setting that puts a link to the console in risk detection emails, has to use the `https` scheme. With an `http://` address, the server log shows a message containing `console.url is not an https URL`.

Change the value to an `https` address, for example `https://agents.example.com`, and restart the server. Give only the scheme, host, and port, because a path on the end causes a separate error, `console.url carries a path`.